**Comparing two outreach-composer gotchas: invented results and repeated corrections**

Among the failure modes listed for the outreach-composer skill in Anthropic's small-business plugin, found in the GitHub repository anthropics/knowledge-work-plugins, two go wrong in different places. One damages the owner's standing with a prospect, and the other damages the owner's trust in the skill.

| | An invented result | Making the same correction twice |
|---|---|---|
| The mistake | The email states a result nobody measured, such as "We helped a similar company cut costs 30%". | Claude fixes the current draft and moves on. |
| The cost | The owner sends it under their own name and must defend it on the call. | The owner concludes the skill is not learning and goes back to writing by hand. |
| The sample | A claim of cutting HVAC spend for dozens of property managers "by up to 30%", a number that came from nowhere. | An owner striking "just following up" out of every batch. |

For the first gotcha, the file stresses that a false claim is "a real problem, not a stylistic one." Its good example names one sample customer and gives a specific change: "Corwin & Bay went from 9 separate contracts to 1 last year, came out 14% cheaper."

The remedy for the second relies on the shared voice profile, where the owner's writing preferences are kept. Claude applies the edit, records it in that profile and reports back, for example with "Cut it, and noted it in your voice profile so it won't come back."